**Capturing screen share sound in the Zoom Video SDK**

When someone shares a screen with audio in a Zoom Video SDK session, the sound of that shared content is kept apart from participant audio. A Windows application that wants the raw data for it overrides a dedicated method of its `IZoomVideoSDKDelegate` class, named `onSharedAudioRawDataReceived`, whose one parameter is an `AudioRawData*`. The example delegate in the Zoom plugin's raw audio capture guide leaves the body open for this handling.

```cpp
// Shared audio (from screen share with audio)
void onSharedAudioRawDataReceived(AudioRawData* data) override {
    // Handle shared audio separately if needed
}
```